Bluesky Posts Skills by Automations.app is a plugin in the Claude marketplace that bundles fifteen writing workflows for Bluesky. The marketplace listing describes all fifteen as instruction-only and says they cover drafting, accessibility, threads, editorial planning, public evidence and review. The plugin has no live integration with Bluesky, and it does not post anything to the platform.